Did the routing file she wrote actually get read? A developer on a pottery-studio kiln scheduler scrolls through raw container output looking for a hint before she tries calling her private tools from Claude.

A filtered log answers it. In the quickstart for MCP tunnels on Claude Platform, which are in research preview and require requesting access, the proxy container is configured with routes: names mapped to internal MCP servers. The quickstart has a single route, `echo`. After `docker compose up -d`, she searches the proxy's log:

```bash
docker compose logs mcp-proxy | grep "route configured"
```

On Windows, the PowerShell version is `docker compose logs mcp-proxy | Select-String "route configured"`.

She should see exactly one `route configured` line, and it should be for `echo`. The containers need a few seconds to start, so an empty result means she should rerun the command.